# Decision guide: where an MCP client's `client_id` comes from

Every Model Context Protocol (MCP) client that authorizes under version 2026-07-28 of the specification, which covers HTTP-based transports, MUST obtain a client ID before starting the authorization flow. Exactly three registration mechanisms are available.

**Client ID Metadata Documents.** The client's `client_id` is an HTTPS URL. On seeing a URL-formatted `client_id`, the authorization server (the party that issues access tokens) fetches a JSON metadata document from that address and validates both the metadata and the `redirect_uris`. Authorization servers and MCP clients SHOULD support this mechanism.

**Pre-registration.** This fits a client that already has a `client_id` for the authorization server. The client uses that existing value.

**Dynamic Client Registration.** The client sends `POST /register`, and the authorization server returns client credentials. Support is a MAY on both sides. The mechanism is deprecated and survives only for backwards compatibility, so its place is with authorization servers that do not support Client ID Metadata Documents.

| Mechanism | What the client does | Status |
| - | - | - |
| Client ID Metadata Documents | Uses an HTTPS URL as `client_id` | SHOULD be supported |
| Pre-registration | Uses its existing `client_id` | One of the three permitted mechanisms |
| Dynamic Client Registration | Sends `POST /register` | Deprecated |

All three paths rejoin at the same point. The client generates its PKCE parameters (`code_challenge` and `code_verifier`), includes `resource`, applies the scope selection strategy, and records the expected issuer. It then sends the browser to the authorization URL with `code_challenge` and `resource`.